**Suggesting a plugin when a session uses a certain host in Bash**

When a Bash command in a Claude Code session contains an `https://` or `http://` URL for a service such as the Terraform registry, that hostname can prompt a marketplace plugin suggestion. The operator supplies only the host in lowercase, leaving off the scheme, any port and any path. Claude Code then looks for an exact match, ignoring case. A plugin can name 20 hosts at most, each up to 128 characters.

```json
"signals": { "hosts": ["registry.terraform.io"] }
```

Within `relevance.signals` in `marketplace.json`, the field is `hosts`.